A freelance developer is building a bot for a catering company's Zoom workspace. He has the app's client ID and secret, but he does not know how to turn them into something that lets the bot speak under its own identity.

According to the Team Chat skill in the partner-built Zoom plugin (Anthropic's knowledge-work-plugins repository), the Zoom Chatbot API uses the client credentials grant rather than a user's OAuth authorization. The app joins `CLIENT_ID:CLIENT_SECRET`, encodes the pair in base64, and sends it as `Basic` authorization to `https://zoom.us/oauth/token`. The request is form-encoded, and its body is `grant_type=client_credentials`:

```javascript
async function getChatbotToken() {
  const credentials = Buffer.from(
    `${CLIENT_ID}:${CLIENT_SECRET}`
  ).toString('base64');

  const response = await fetch('https://zoom.us/oauth/token', {
    method: 'POST',
    headers: {
      'Authorization': `Basic ${credentials}`,
      'Content-Type': 'application/x-www-form-urlencoded'
    },
    body: 'grant_type=client_credentials'
  });

  return (await response.json()).access_token;
}
```

The token he needs is the `access_token` field of the JSON response.